A person who discusses sleep or heart rate data from Apple Health with Claude on iOS (a beta for Pro, Max and Ultra plans, US only) will find that health information stays out of Claude's memory by default. That changes if the person opts in, after which health-related context from conversations may be remembered. The option to turn on is named **Include sensitive topics in memory**.